**Q: Does limiting the sites that web search and web fetch can reach work with every Claude model? We call the Claude API directly and switch models often.**

Yes. On the Claude API, web domain restrictions (the `allowed_domains` and `blocked_domains` lists for the `web_search` and `web_fetch` tools) are supported for all models. The thing that varies is status by API: the feature is Available in the Messages API and in Beta in Managed Agents, where it requires the `managed-agents-2026-04-01` beta header.

Claude Platform on AWS and Claude Models on Google Cloud (Anthropic managed) have the same support as the Claude API: Messages API Available, Managed Agents Beta, all models in both.